**How do I stop Claude from attaching extra repositories without losing scheduled tasks and the other built-in cloud session tools?**

Deny just that tool. These abilities come from Claude Code Remote, the MCP server Anthropic's control plane attaches to Claude Code cloud sessions, including self-hosted ones (public beta, Team and Enterprise plans). Take the server-level rule, then append two more underscores and the tool name. The server can be registered under any of three names, matched exactly, so do it for each. For `add_repo`:

```json
{
  "permissions": {
    "deny": [
      "mcp__Claude_Code_Remote__add_repo",
      "mcp__claude-code-remote__add_repo",
      "mcp__bf7c680d-5fdc-5ef4-b4a0-abadb619bf0a__add_repo"
    ]
  }
}
```

The server's remaining tools stay available.